**`$workspaceMiddleware`: anatomy of a workspace-header middleware in PHP**

`$workspaceMiddleware` below is a closure for the Claude API PHP SDK that takes a `RequestInterface` and a callable `$next` and returns a `ResponseInterface`, both interfaces from `Psr\Http\Message`. It adds `anthropic-workspace-id` only when the request lacks that header, then forwards the request with `$next($request)`. Registration happens through the `'middleware'` array in `requestOptions:`.

```php
use Anthropic\Client;
use Psr\Http\Message\RequestInterface;
use Psr\Http\Message\ResponseInterface;

$workspaceMiddleware = function (RequestInterface $request, callable $next): ResponseInterface {
    if (!$request->hasHeader('anthropic-workspace-id')) {
        $request = $request->withHeader('anthropic-workspace-id', 'wrkspc_...');
    }

    return $next($request);
};

$client = new Client(requestOptions: ['middleware' => [$workspaceMiddleware]]);
```